"We run everything on Google Cloud, so is this model out of reach?" asks the lead developer of a capture-the-flag training site. Her organization has just been verified through one of Anthropic's verification programs, which is the condition for using Claude Mythos 5.2, and she has started sketching a proxy to reach the model from outside her cloud.

The proxy is unnecessary for availability. Claude Mythos 5.2 is offered on five platforms, and two of them are on Google Cloud:

- Claude API
- Amazon Bedrock (bedrock-runtime)
- Claude Models on Google Cloud (Google managed)
- Microsoft Foundry
- Claude Models on Google Cloud (Anthropic managed)

She can choose either the Google managed or the Anthropic managed offering. On both, the model ID is `claude-mythos-5-2`.